When an eval case for a shopping or merchant agent cannot run yet, the author keeps it and records why, using a `skip` field instead of deleting the case:

```json
"skip": "<reason, when a case cannot run yet>"
```

When cases do run and some fail, a report needs a way to tell which failures matter, and the `priority` and `difficulty` fields supply it. Both conventions come from the case shape in the commerce-evals skill, part of the commerce-builder Claude Code plugin in anthropics/commerce-agents.